The Claude Enterprise Analytics API gives programmatic access to reporting for a Claude Enterprise organization. It returns per-user engagement metrics, usage and cost data, and Claude Code activity in the form of commits, pull requests and lines of code. It requires an API key created in the Enterprise organization, as Claude Console keys don't carry over. Admins who want to view reporting without writing code can open Analytics in the Claude admin panel.